A university IT technician wants a bot in Zoom chat that answers when staff type a command. He plans to develop on his laptop and isn't sure what has to be configured before any code will run.

A bot identity means the Zoom Chatbot API, and the Zoom plugin's `build-zoom-team-chat-app` skill lays out eight getting-started steps for it:

1. Read the API Selection Guide.
2. Complete Environment Setup.
3. Obtain the Client ID, Client Secret, Bot JID, Secret Token and Account ID.
4. Enable Team Chat in Features.
5. Configure the Bot Endpoint URL and Slash Command.
6. Set up ngrok for local testing.
7. Implement a webhook handler.
8. Send a first chatbot message.

The webhook handler matters because the skill describes the chatbot lifecycle as `User Action → Webhook → Process → Response`. The ngrok step addresses his laptop setup, since the skill lists ngrok for local webhook testing.